Dates usually appear at the end of an Anthropic tool's `type`, but one Claude API server tool carries its date in a request header. There, `anthropic-beta` is set to `mcp-client-2025-11-20`, `mcp-client-2026-09-15` or `mcp-client-2026-11-21`, whichever your platform accepts, while the `type` remains the plain string `mcp_toolset`. The tool versioned this way is the MCP connector, so moving between its versions means changing the header.